The Mojo — Pocket Capture connector for Claude answers plain-language questions about a user's own lead capture operation. Its marketplace listing names four kinds: who to follow up with, how a capture point is converting, whether adoption is growing, and whether anything in the setup is broken or going to waste. Pocket Capture collects its leads through QR codes, links and forms at events, booths and sites.